**Briefing: where the Slack Managed Agents quickstart keeps its information**

*Subject:* the Slack × Claude Managed Agents quickstart in the anthropics/claude-quickstarts repository. Its bridge, the server that passes messages between Slack and an Anthropic-run Managed Agent, has no database. Two kinds of information still need a home.

**Routing information lives on the session.** The session's `metadata` holds `slack_channel` and `slack_thread_ts`, and nothing else is used for routing. The bridge is therefore stateless and needs no mapping table. On the return path, `src/managed-agents-webhook.ts` runs `beta.webhooks.unwrap` on an incoming webhook, filters by metadata and calls `chat.postMessage`.

**Resource IDs live in a lockfile.** Running `ant apply agents environments` with the `ant` CLI displays a plan. After the user approves, it creates the agent and the environment and records both IDs in `claude-lock.json`. The module `src/resources.ts` reads them from there, and `CLAUDE_*_ID` serves as the fallback for anything the lockfile does not list.

**The lockfile also determines what an update covers.** To alter the agent's tools, prompt or model, a developer edits the agent's file, `agents/slack-assistant.md`, and runs `ant apply` bare, with no arguments. Every file tracked by the lockfile is reconciled, and a new version of the same agent is published.

**Version control differs by context.** Readers of the quickstarts repository each create their own resources, which is why that repository ignores `claude-lock.json`. The README's advice for a developer's own project is the opposite: commit the file.